**How do I get one grand total for a date range from Claude's Usage and Cost Analytics API? I'm currently summing rows myself.**

Leave out both `group_by[]` and `time_bucket_width`. In this beta API, a row stands for one combination of the dimensions you grouped by, so grouping by `model` and `workspace_id` gives a row per model and workspace pairing. When you group by nothing and ask for no time buckets, the response is a single row that totals the whole range. With the Python SDK:

```python
client = anthropic.Anthropic()

rows = client.beta.organization.analytics.usage.list(
    starting_at="2026-09-01T00:00:00Z",
    ending_at="2026-10-01T00:00:00Z",
)

for row in rows:
    print(row.usage.total_tokens)
```